**How spend limits resolve in a Claude Enterprise organization**

The Claude Enterprise Admin API gives an organization three controls over usage credits: capping what each member spends during a recurring period, seeing where a member's limit comes from, and acting on members' requests for more. The API is in public beta. Only organizations on Claude Enterprise plans with usage credits enabled can use it, and the Primary Owner enables usage credits under Billing settings in Claude.

The cap that actually applies to a member is the *effective spend limit*. It is resolved from levels called *scopes*, of which there are four types:

- `user` targets one member through `user_id`, which matches the IDs from the Admin API users endpoints.
- `seat_tier` is a tier default, identified by a fully-qualified `seat_tier` value such as `enterprise_standard` or `enterprise_tier_1`.
- `rbac_group` is a group default, identified by `rbac_group_id`, for organizations that manage limits by group.
- `organization` is the organization-wide default and has no fields.

More types may appear, because `scope.type` is an open string. A client that meets an unfamiliar value should treat it as opaque and fall through.

A member without a per-user override inherits from the seat tier, the group or the organization default. `GET /v1/organizations/spend_limits/effective` lists every current member with the resolved limit, the `source` it was resolved from, and period-to-date spend. To break inheritance for one person, `POST /v1/organizations/spend_limits` writes an override that holds no matter what the member would otherwise inherit. Deleting that override restores the inherited limit.

Two values of a limit's `amount` carry special meaning and are opposites: `null` means there is no limit, and `"0"` means usage credits are disabled for the member.